A developer at an HR software company already has a script that onboards corporate clients on Claude Platform. She plans to extend it to attach each client's own bucket, and her first idea is to reuse the credential that the script already loads.

That is the wrong credential. Connecting a customer's bucket under Enterprise Frontier Safeguards (EFS, in beta) uses the same Admin API calls as customer-owned storage, with settings specific to a customer's bucket, such as `user_profile_id` on `POST /v1/organizations/external_storage`. Those calls authenticate with the credential for customer-owned storage requests: the one described for Amazon S3 requests if the bucket is in S3, or the one for Cloud Storage requests if it is in Google Cloud Storage. The credential for onboarding calls isn't used here, so her script needs a storage credential for this step.